**Which identifier to keep for a memory**

An application that refers to the same document in a Claude API memory store (beta) over time should hold on to the document's ID. The path can be changed later, while the ID does not change with it. Retrieving, updating and deleting all take that ID. The documents in question are called memories: each is a piece of text stored at a path in a memory store, and the API represents one as a `BetaManagedAgentsMemory` object.